**Incident review: a Ruby report script that stopped authenticating**

*Background.* A developer ran a reporting script against the Claude API using the `anthropic` Ruby gem, version 2.22.0. The script created its client with `Anthropic::Client.new` and no arguments, so credentials came from the environment. That constructor accepts `ANTHROPIC_API_KEY`, `ANTHROPIC_AUTH_TOKEN` or an `ant auth login` profile; this laptop had only the profile, made with the `ant` command-line tool.

*What happened.* The script worked in the morning and returned 401 errors after lunch. No code had changed. `ant auth status` showed an `expires` time that had already passed.

*Cause.* Through at least gem 2.22.0, the Ruby client reads an `ant auth login` sign-in but never renews it. The sign-in itself was still good.

*A rejected fix.* Someone proposed pasting a key into `Anthropic::Client.new(api_key: "your-api-key")`. That was declined: switching to a key was unnecessary, and hardcoding one is to be avoided unless a specific key must be injected.

*Resolution.* The developer was working inside Claude Code, so she typed the renewal herself at the prompt:

```
! ant models list
```

She did not let Claude Code run it, because with the Bash sandbox on, its own run cannot save the new token and she might have had to sign in again.

*Follow-up steps recorded for next time.* Should that command fail, type `! ant auth login` to sign in afresh. Should the 401 survive a renewal, look at `XDG_CONFIG_HOME` to see whether `ant` and the gem are reading different folders.